**Worked example: picking a coding model at three pass rates**

Anthropic measured Claude Opus 5.5, Claude Fable 5.1 and Claude Fable 5.2 on 463 of the 478 problems in its SWE-bench Pro subset, the ones whose reference solutions also pass without network access. Scores on this subset can't be compared with the public leaderboard. Effort is the per-request level that trades cost against intelligence. Here are the results, sorted by share solved:

| Model | Effort | Solved | Cost per solved task |
| --- | --- | --- | --- |
| Claude Fable 5.1 | `high` (default) | 92.4% | $1.17 |
| Claude Opus 5.5 | `medium` (default) | 93.1% | $0.22 |
| Claude Fable 5.2 | `low` | 94.6% | $0.39 |
| Claude Opus 5.5 | `high` | 95.5% | $0.30 |
| Claude Fable 5.2 | `high` (Messages API default) | 96.3% | $1.39 |
| Claude Opus 5.5 | `xhigh` | 96.5% | $0.75 |

Suppose the target is about 96%. Opus 5.5 at `xhigh` ties Fable 5.2 at `high` and costs a little more than half as much for each solved task.

With a target near 95%, Opus 5.5 at `high` delivers 95.5% for $0.30, which is less than Fable 5.2 costs even at `low`.

A team already running Fable 5.1 at its default would read the third row: Fable 5.2 at `low` solved more problems for about a third of the cost.

The full subset tells a similar story about the older Fable model. There, Opus 5.5 at `medium` solved 92.8% for $0.22 per solved task and Fable 5.1 at `high` solved 92.3% for $1.19, in a single run. Opus 5.5 came in at about a fifth of the cost, the scores matched within run-to-run noise, and both models largely saturate the subset.